**Letting Claude Code investigate without editing files**

A developer may want Claude Code to study a project and work out an approach before any file is edited. That calls for a mode where file edits are unavailable but reading files and running shell commands remain allowed, so Claude can collect what it needs to decide how to implement the change. Claude Code provides this as Plan Mode, the quickest route through the Explore and Plan steps of the Explore, Plan, Code, and Commit workflow.